**Q: Are fetching a session's details and deleting a session handled in the same file in the Deal Desk starter?**

They are. Both handlers sit in `app/api/session/[id]/route.ts` in the Deal Desk Managed Agents workshop app. TODO 4 calls `client.beta.sessions.retrieve(id)`. The right rail polls it to show the session's status, agent config, tools and outcome evaluations, so after finishing TODO 3 you can watch a session you just messaged change to `running`. TODO 7 calls `client.beta.sessions.delete(id)`, which the Delete button triggers after a confirm step. Note the singular `session` in the path; listing and creating sessions live in `app/api/sessions/route.ts`.